**Half our traffic goes to the Claude API directly and half through Claude Models on Google Cloud (Anthropic managed). One federation rule for both?**

Only the direct half can use it. The setup for Workload Identity Federation (an issuer, a service account, and a federation rule in the Claude Console) is for workloads that call the Claude API directly. A workload that reaches Claude through a cloud platform's own endpoint authenticates with that platform's credentials, so your Claude Models on Google Cloud (Anthropic managed) traffic uses Google Cloud credentials.

Google Cloud can still serve as the identity provider for the direct half: a workload there can take a JWT from the Google Cloud metadata server and exchange it for an Anthropic access token.